Sessions that are blocked from spawning in a Claude Code self-hosted environment call for three steps: open the environment's Activity tab and read each error, correct the cause, and select Retry. The blocked count can remain above zero after the fix. Prometheus spots these sessions through the orchestrator, the process that starts runners, counting only instances connected within the last 2 minutes:

```
max by (namespace) (claude_code_self_hosted_orchestrator_queue_circuit_broken_sessions and on (instance) max_over_time(claude_code_self_hosted_orchestrator_connected[2m]) == 1) > 0
```

With `for: 1m` and severity `critical`, this is the sample alert `ClaudeOrchestratorCircuitBroken`. The feature is a public beta for Team and Enterprise plans.